Deciding where each piece of an in-client Zoom web app belongs follows a simple split. User-facing code goes in a frontend that the embedded browser inside Zoom loads, while OAuth and API work goes in a backend. Bridging them is the Zoom Apps SDK (`@zoom/appssdk`). This division is the architecture laid out for Zoom Apps by the `zoom-apps-sdk` skill in the partner-built Zoom plugin for Claude, which treats it as the foundation to learn first.